Real traffic shouldn't be the first thing a workspace receives after you turn on Enterprise Frontier Safeguards (EFS, in beta) on Claude Platform. Begin with test requests that hold nothing sensitive. When your bucket selection has taken effect, fresh objects land under `slab/` or `safeguards-data/slab/` in the **Sealed Safety Data storage** bucket; allow 10 minutes from the first one before going live. A bucket that already gets another workspace's data calls for asking your Anthropic account team. EFS setup names this part **Check your setup**.